**My test suite flags the opening stream event as "wrong model" now and then. Is the API misrouting me?**

If the request has server-side fallback on, this can be expected behavior. That Claude API beta (header `server-side-fallback-2026-07-01`) retries a refused request on another model inside the same call, and its `message_start` event can name either the model you requested or the fallback model.

Two situations put the fallback model there from the outset. One is a refusal that happened before any output was produced. The other is sticky routing being in effect for the request. So a call made with `model="claude-opus-5-6"` and `fallbacks="default"` may open with a different ID. Have the test read `message.model` as the starting model, and update it from `to.model` at each `fallback` block.